A crossword helper is sold as a component that other companies run on their own Claude API organizations, some of which have HIPAA readiness enabled. It shows headings for Claude's reasoning and can look things up through a browser. On one customer's account the headings fail with a 400 error while browsing works, so the developer concludes that browsing is covered.

That conclusion is wrong. In the Messages API, thinking titles and the browser use tool are both HIPAA ineligible, and only their enforcement differs. A request from a HIPAA-enabled organization that sends the thinking titles beta header `thinking-display-titles-2026-12-01` returns a 400 error. Requests that include the `browser` toolset are not blocked, although the tool is not covered.

For such accounts, the developer should omit the beta header and keep protected health information away from the browser use tool. Both features are eligible for zero data retention.